A wildcard that pre-allows every tool of a Model Context Protocol (MCP) server is a pattern to avoid in Claude Code plugin commands. This form is marked as wrong:

```markdown
allowed-tools: ["mcp__plugin_api_server__*"]
```

The recommended alternative is to name only the specific tools that a command needs, such as `mcp__plugin_api_server__read_data`. Both the warning and the recommendation come from the best practices of mcp-integration, a skill in the plugin-dev plugin in anthropics/claude-plugins-official.